The contextual limitation notice in the Prior Authorization Review Skill of Anthropic's anthropics/healthcare repository is a message Claude is told to display after the coverage policy search. It reads: "Note: Coverage policies are sourced from Medicare LCDs/NCDs. If this review is for a commercial or Medicare Advantage plan, payer-specific policies may differ." The search it accompanies runs through the CMS Coverage MCP Connector during the Intake & Assessment subskill.